The Operations command-center page in the Claude for Manufacturing plugin carries the morning numbers, the downtime log, exceptions and the maintenance picture. Chain 3 feeds it nightly and Chain 4 feeds it on a breakdown. It is a live dashboard that only Chain 3 publishes. Chain 4, and the `daily-production-report` skill when run alone, offer the page in the conversation instead, because two pages showing the same numbers is how a meeting ends up arguing about which is right.